**Will a personal chat show up in the team analysis?**

A graphic designer once used his work Claude account to plan a family holiday. He then hears that an Admin is running an analysis of the design team's usage, with short summaries of sessions, and wonders whether his trip will appear under his name.

Smart reports, the Claude Enterprise feature doing that analysis, treat such sessions differently. Sessions that Claude identifies as involving restricted topics, including personal conversations, are used only for aggregate analysis and don't include summaries. Personal conversations go a step further: they also don't include individual sessions or names. If Claude identifies the holiday planning as a personal conversation, it contributes only to aggregate figures. The report shows no summary of it, no individual session entry, and no name.